Putting a brief on the docket exposes the filer under Rule 11 and Rule 3.3, so an AI-generated draft cannot go straight to court. Review, editing and professional responsibility have to come from a licensed attorney first. Anthropic's brief-section-drafter skill, part of the claude-for-legal litigation-legal plugin, makes this point in the cover notes it has Claude write for the reviewing attorney, where the output is marked "Draft only — not a filing."